**On turn 3 the Claude API gave me `"diagnostics": null`. I assumed null means the check failed, but my cache read count is large. Which do I believe?**

Both, because they agree: the prompt cache hit. Cache diagnostics compares your Messages API request with the earlier one named in `diagnostics.previous_message_id`. When you passed a real response `id` there, a `null` in the response's `diagnostics` field means nothing diverged before the last cache breakpoint. It does not signal a failure. Together with a high `usage.cache_read_input_tokens`, it describes a successful hit.

Do not confuse it with `{"cache_miss_reason": null}`, a different value meaning the comparison was still running. `diagnostics` is also `null` on a first turn or when the request omitted the object, so confirm you sent a real ID.